**Uncaught exceptions in Claude Agent SDK tool handlers**

An uncaught exception is one that escapes a custom tool's handler, the function that runs when Claude calls the tool. In the Claude Agent SDK, the in-process MCP server converts it to an error result whose text is the raw exception message, with no context added. Claude sees that message, and the agent loop continues. For a Python `@tool` handler, the text is the bare `str(e)`. For a TypeScript `tool()` handler, it is the raw message of the thrown error.